**Decision guide: which request lists user profiles on your platform**

List User Profiles returns your organization's user profiles, newest first unless you choose another order. The path ends in `/v1/user_profiles` on all three platforms below, but the host and the authentication differ.

**You call the Claude API directly.** Send your API key as a bearer token to `api.anthropic.com`.

```bash
curl https://api.anthropic.com/v1/user_profiles \
    -H 'anthropic-version: 2026-10-21' \
    -H "Authorization: Bearer $ANTHROPIC_API_KEY"
```

**You use Claude Platform on AWS.** The host name includes your AWS region, and the request is signed with AWS SigV4 using an access key, a secret key and a session token. The request also names a workspace in `anthropic-workspace-id`.

```bash
curl https://aws-external-anthropic.$AWS_REGION.api.aws/v1/user_profiles \
    -H 'anthropic-version: 2026-10-21' \
    --aws-sigv4 "aws:amz:$AWS_REGION:aws-external-anthropic" \
    --user "$AWS_ACCESS_KEY_ID:$AWS_SECRET_ACCESS_KEY" \
    -H "x-amz-security-token: $AWS_SESSION_TOKEN" \
    -H "anthropic-workspace-id: $ANTHROPIC_AWS_WORKSPACE_ID"
```

**You use Google Cloud (Anthropic managed).** The URL on `claude.googleapis.com` contains your project, and the bearer token is an access token printed by `gcloud`.

```bash
curl https://claude.googleapis.com/v1/projects/$ANTHROPIC_GOOGLE_CLOUD_PROJECT/locations/global/claudeOrganization/invoke/v1/user_profiles \
    -H 'anthropic-version: 2026-10-21' \
    -H "Authorization: Bearer $(gcloud auth application-default print-access-token)"
```

The endpoint defines `anthropic-version` and `anthropic-workspace-id` as optional headers. All three requests send the version as `2026-10-21`, and only the AWS request sends a workspace ID. The endpoint replies with `data`, the array of `UserProfile` objects on the current page, and `next_page`, which is a cursor string for fetching more or `null`.